**Charged for text the application never received**

An engineer compares the answer returned by a non-streaming Claude API call with its cost and finds more output billed than the visible text explains. One cause is a mid-output decline. The first model wrote part of a reply and refused, another model took over, and the partial reply was left out of what came back. Those output tokens remain billable. The behavior belongs to server-side fallback, in beta on the Claude API and Claude Models on Google Cloud (Anthropic managed), where `usage.iterations` records each attempt.